Ten minutes before a call, an executive coach named Priya is searching her inbox for the last thing a client sent, the agreement they signed and whether an invoice went out. The pieces are scattered across threads.

The CRM feature of the Bonsai plugin for Claude is aimed at this problem. A CRM is a record of clients and their history. With it, Priya can add contacts and companies, keep notes, and see each client's emails, meetings, documents and invoices. Bonsai describes the result as everything about a client in one place, without digging through an inbox. She works by asking Claude once Bonsai is connected; Bonsai's example request is "Add Alex Rivera at Acme as a contact." The plugin's tools include `create_contact`, `create_company`, `create_note` and `get_company`.